`claude mcp login`, the Claude Code shell command for OAuth sign-in to a Model Context Protocol (MCP) server, detects when no local browser is available. An SSH session and Linux without a display server are two such cases. The command then prints the authorization URL instead of trying to open a browser. Open that URL on your local machine, then paste the full redirect URL from the address bar back at the prompt. Pasting needs an interactive terminal, so connect with `ssh -t`.